To find a closed matter that is still readable though no longer active, look in `matters/_archived/<slug>/`. An open matter is in `matters/<slug>/`, named by its slug or identifier, and the practice-level profile is the file `CLAUDE.md`. All three locations are relative to `~/.claude/plugins/config/claude-for-legal/ai-governance-legal/`, which is the storage root for matter data in the ai-governance-legal plugin from Anthropic's claude-for-legal GitHub repository.